The closing-checklist skill's gate, in Anthropic's claude-for-legal corporate-legal plugin, gives a non-lawyer without attorney review a brief to bring to an attorney. It covers the full conditions-precedent list with status, items where evidence of completion is weak or missing, waivers or side letters needed for items that won't close in time, and open questions such as pending counterparty consents and MAC (material adverse change) or bring-down risk. It also supplies questions for the attorney: is this ready to call closed, are any conditions being walked past that shouldn't be, and what needs to go on a schedule of exceptions.